A training center runs Claude Code on sixty classroom computers. The instructor doesn't want surveys interrupting lessons, and the network technician prefers to cut traffic that the exercises don't need. Until now they have edited each machine's shell profile separately.

The telemetry opt-out in Claude Code managed settings handles every device from one policy. In the `env` key, the technician sets `CLAUDE_CODE_DISABLE_NONESSENTIAL_TRAFFIC` to `1`. That single variable turns off three kinds of Anthropic-bound traffic: usage metrics, error reports, and surveys.

Per-category variables also exist, for an organization that wants to switch off some categories and keep others. The technician can deliver the policy through MDM, a managed settings file on disk, or the Claude admin console, which requires a Claude for Teams or Enterprise plan.